# Configuration review: branding change for Claude Desktop on 3P

A colleague proposes these values for devices running Claude Desktop in third-party (3P) mode and configured through Setup, with the logo delivered alone in a first MDM profile.

| Key | Proposed value |
| - | - |
| `deploymentDisplayName` | `Example Corp` |
| `deploymentDisplaySubtitle` | `Engineering` |
| `deploymentLogo` | `https://example.com/logo.png` (1,600 × 900 pixels) |
| `endUserAttribution` | `false`, expecting no login name in telemetry |

**Name and subtitle: fine on 1.24012.0 or later.** The name appears in places such as the sidebar and announcements, where an unset key gives the inference provider's name or none. The subtitle follows it in the account-menu header. Under the Admin Console the name is set automatically and the subtitle is unavailable.

**Logo value: change it.** A web address is not read. Use `data:image/png;base64,` plus the base64 text (line breaks are ignored), or pick the image in Setup. Stay within 32,768 characters, about 24 KB, and 1,024 pixels a side, and make it square to avoid cropping. It replaces the user's initials at the bottom left and shows in announcements. It needs 5.11492.0 and is unavailable in the Admin Console.

**Logo profile: plan for its costs.** Alone or with app-behavior keys only, it keeps other sources' settings. As with `organizationAnnouncement`, update every device first. A first profile blocks WSL (see `disableWslSessions`), and over Setup it takes Code's shell offline on macOS and Linux until Setup sets `allowedEgressHosts`.

**Attribution: the expectation is wrong.** `process.owner`, the OS login name, is always sent. Replace it with a static `process.owner` in `otlpResourceAttributes`. A static `enduser.id` there takes priority in telemetry and is sent even with attribution off.